Several automation scripts run at the startup where Dmitri handles infrastructure, each with its own key. When an event shows up in the organization's history, he wants to trace it to a key instead of messaging every script's owner.

Activities returned by `GET /v1/compliance/activities`, the feed in Anthropic's Compliance API, include an `actor` object. In the example response, the actor is an API actor and has this shape, with placeholder values:

```json
"actor": {
  "api_key_id": "api_key_id",
  "ip_address": "ip_address",
  "user_agent": "user_agent",
  "type": "api_actor"
}
```

Dmitri checks for `"type": "api_actor"`, then reads `api_key_id`, `ip_address`, and `user_agent`. The type check matters because `APIActor` is only one of several actor kinds, alongside `UserActor`, `UnauthenticatedUserActor`, and others. The `type` inside `actor` is separate from the activity's own `type` field.